Quiz authors at an online school generate full practice exams and wait a long time for the last question. The school's account is on Claude Models on Google Cloud (Google managed), and its developer has sketched a quicker version as a Managed Agents agent on Claude Opus 5.5.

Fast mode is the right feature, offering up to 2.5x higher output tokens per second, but the sketch needs two changes. On the Google managed platform, fast mode is available through the Messages API for Claude Fable 5.2, Claude Mythos 5.2 and Claude Opus 5.6. Neither Claude Opus 5.5 nor Managed Agents is listed for fast mode there.

The workable design sends Messages API requests to one of those three models with `speed: "fast"` on the request. None of the three is listed as needing a beta header. Google Cloud sets the fast mode prices on this platform.